**Preventing unchecked citations, accidental waiver and unconfirmed actions**

A lawyer relying on a drafted document needs to tell research-tool citations from ones that still require checking, needs privilege not to be waived by mistake, and needs nothing filed, sent or executed without saying so. Tagging each citation by where it came from, marking privilege conservatively and requiring explicit confirmation before consequential actions are the three answers to those needs that Anthropic's README describes for the Employment Counsel Plugin, `employment-legal`, in anthropics/claude-for-legal.